**Keeping unfinished eval suites out of trend charts**

A Claude Code plugin eval suite can stop short, and a chart of scores over time should exclude those results. The recorded cause is one of `cost_ceiling`, `interrupted` or `auth_failed`. In the JSON document that `claude plugin eval` writes, the cause appears in `partialReason`, and the flag to filter on is `partial`, which is `true` for an unfinished suite.